**Q: Claude Code popped up a multiple-choice question and I had to step away. Will it time out and pick something for me?**

By default, no. Those multiple-choice prompts come from Claude Code's built-in `AskUserQuestion` tool, and its questions stay open until you answer them by default. You can leave the question on screen, come back, and choose your answer then. The tool exists to gather requirements or to clarify ambiguity. If your request could be read more than one way, or a requirement is missing, Claude can use `AskUserQuestion` to put the options in front of you as a multiple-choice question. `AskUserQuestion` is also the exact name to use for it in permission rules, hook matchers and subagent tool lists.